Ingrid distributes Claude Code settings for a design agency, and her gateway exposes a model released before Claude Opus 4.8 under a custom alias. The logs show `400` responses reading `Unexpected role "system"`, although developers barely notice anything.

These are mid-conversation system messages. Claude Code sends some reminder and attachment text as `role: "system"` entries inside `messages`, with no beta header. It does this for Claude Opus 4.8, for models released after it, and for model IDs it doesn't recognize. An unrecognized alias like Ingrid's therefore receives system entries even though the model behind it is older.

When the upstream rejects the entries with a `400` like hers, Claude Code retries without system messages. To stop system messages on an alias of a model released before Claude Opus 4.8, Ingrid adds a `modelOverrides` entry to the settings she distributes.